**I inherited a Claude Enterprise script that calls `/v1/organizations/analytics/user_usage_report`. Is that part of the new analytics API, given the path?**

The path is shared, but that report is legacy. Four legacy Claude Enterprise reports sit under `/v1/organizations/analytics/`: `usage_report`, `cost_report`, `user_usage_report` and `user_cost_report`. The beta Usage and Cost Analytics API is the pair `/v1/organizations/analytics/usage` and `/v1/organizations/analytics/cost`.

The four older reports have the same limits as the new pair: an earliest date of 2026-01-01, a 456-day lookback and a data delay of 4 to 24 hours. They don't help with same-day or pre-2026 reads. Don't confuse them with the legacy Admin API reports `/v1/organizations/usage_report/messages` and `/v1/organizations/cost_report`, which have no date floor.